"Introduction to Model Context Protocol" and "Model Context Protocol: Advanced topics" are the two Model Context Protocol (MCP) courses in the "Learn the products" group of Claude Academy. The introduction has 10 lessons and a listed duration of 1 hr. The advanced course has 11 lessons and is listed at 1.5 hr. Both include 1 quiz and offer a completion badge.